**Q: Unknown policy keys just get ignored, right? I'm about to add `releaseChannel` to our Windows machine policy, and some PCs run old Claude Desktop builds.**

Don't count on the key being ignored. Claude Desktop app versions from before `releaseChannel` existed may reject a Windows or Linux machine policy that names the key, and then turn off local settings. Check which versions your PCs run before you add `releaseChannel` to the policy.

The key selects the update channel: `stable` by default, or the slower `staggered`. It has no effect on Linux or on installs from the Microsoft Store, so naming it in a Linux machine policy risks the rejection on older versions without slowing any releases.